A backend developer, Aisha, starts a Code session in Claude Desktop and gets "Organization not allowed on this computer". Her teammate, on an older build, tries the same thing in the same organization and sees "Couldn't verify your sign-in". They assume they have two separate problems.

They likely have one. In standard Claude Desktop, where other accounts are blocked, "Organization not allowed on this computer" means that a Code session or a task tried to start in an organization that isn't allowed. Versions from 4.23118.0 and before 6.6395.0 show "Couldn't verify your sign-in" for the same situation, so the teammate should check his version number. Both should check which organization the session is starting in. If the **Block other accounts after a member signs in** switch is the cause, an administrator can add that organization to the **Allowed organizations** list.